**Q: Am I right that in Anthropic's commerce agent design, the shopping agent can't charge a customer by itself?**

Yes. Anthropic's guide to the anatomy of effective commerce agents sets the rule "The model stages; a person or a policy applies." No model tool call moves money or changes the business. Order placement, payments, refunds, price changes, and campaign launches all end in an action controlled by the harness, the code around the model, instead of by the model. For consumer agents the protection is structural. The checkout tool renders the cart with a button to place the order, and the backend interface the agent calls has no charge method at all.